The value 32000 appears as the sample rate in the Zoom plugin's example of sending PCM audio into a Zoom Video SDK for Linux session. That call sits in `onMicStartSend`, and `sender_` is the `IZoomVideoSDKAudioSender*` saved earlier when `onMicInitialize` fired. Before the application joins, it places the object on `session_context.virtualAudioMic`. The pattern is called virtual audio injection, and the class behind it, `MyMic`, implements `IZoomVideoSDKVirtualAudioMic`.

```cpp
void onMicInitialize(IZoomVideoSDKAudioSender* sender) override {
    sender_ = sender;
}

void onMicStartSend() override {
    char* audioData = LoadPCMAudio();
    sender_->Send(audioData, length, 32000);
}

// Set before joining
session_context.virtualAudioMic = new MyMic();
```